Training staff at an agricultural cooperative want separate example collections for people who use Claude in Slack, in Cowork and in projects. The developer has been guessing each conversation's origin from whether it has an agent as owner.

The Compliance API states the origin directly. Each session from `GET /v1/compliance/apps/sessions/remote` has `product_surface`, a string or `null` that identifies the product that created it:

- `claude_projects`: sessions in the new projects experience.
- `cowork_remote`: Cowork sessions in the cloud, including those started on claude.ai web or mobile and cloud runs of Cowork scheduled tasks.
- `claude_tag`: Claude Tag sessions started in Slack.

She routes on this field, keeps a bucket for `null`, and passes unrecognized values through. The endpoint needs a Claude Enterprise organization and a Compliance Access Key scoped `read:compliance_user_data`; coverage of some products is in beta.